**What to put on the machine that upgrades self-hosted Claude Managed Agents**

Whether the deployment uses Kubernetes or Docker Compose, the upgrade machine for self-hosted Claude Managed Agents needs the new software and the tool that the backup commands depend on. The software arrives as the new release's `.tar.gz` archive. The backup dependency is an encryption tool named `age`, and the minimum version to use is 1.4.0. Check for both items before you begin the upgrade.